# Worked example: two GitHub pull requests with `/ship` and `/steward`

Priya uses Claude Code on a GitHub repository, where `/ship` needs v2.1.333 or later. `/ship` opens a pull request if her branch lacks one, reviews the change, and starts a watch, in which Claude keeps checking the pull request and pushes fixes. `/steward` skips the review on an open pull request.

**A small change.** She has finished a rename and wants a light review. Her repository has a lint bot that she trusts, named `my-lint-bot`. She types:

```
/ship low +my-lint-bot
```

`low` is the review's effort level, chosen from `low`, `medium`, `high`, `xhigh`, and `max`. Had she left it out, the review would run at `high`. It comes first because the effort level leads whenever arguments are combined. The `+my-lint-bot` part has Claude read that bot's comments as well. Comments can lead Claude to run commands and push, so she names only bots that she trusts.

**Checking the limits.** While the watch runs, she types `/ship terms`. It lists what Claude may do during a watch and what restricts it, and because the watch is active she gets her host's terms.

**An existing pull request.** Later she turns to pull request 41, which is her own and needs no new review. She ends the first watch with `/ship stop`, checks out the branch for 41, and types:

```
/steward 41
```

The pull request's URL would work in place of the number. A watch needs both conditions that she met: the pull request is hers, and its branch is checked out. She adds no effort level, since only `/ship` takes one. `/steward stop` ends this watch.